# Briefing for a technical lead: adopting mid-conversation system messages

**What it is.** Claude can receive a system instruction partway through a conversation. In the Messages API, the application appends a message whose `role` is `"system"` to `messages`, at the spot where the instruction should take hold. Managed Agents handles this with a `system.message` event, effective for the current turn and all subsequent ones; the `system` field on the agent itself is fixed for the duration of a session.

**What it doesn't replace.** Instructions settled before the conversation opens should remain in the Messages API's top-level `system` field. There they are part of the stable prefix that prompt caching reuses on later turns.

**Maturity.** System messages are stable. The companion feature, mid-conversation tool changes, which offers or withdraws tools between turns, is in beta.

**Model coverage.** Thirteen models support both features: `claude-fable-5-2`, `claude-fable-5-1`, `claude-fable-5`, `claude-mythos-5-2`, `claude-mythos-5-1`, `claude-mythos-5`, `claude-opus-5-6`, `claude-opus-5-5`, `claude-opus-5`, `claude-opus-4-8`, `claude-sonnet-5-6`, `claude-sonnet-5-5` and `claude-haiku-5-5`. A service on a model without support has two options: migrate to a supported model, or keep using the top-level `system` field, accepting that an edit there invalidates the cache for what follows.

**Data handling.** The feature changes the shape of a Messages API request and nothing more. These messages travel the standard inference path, and nothing is stored server-side once the response is returned. Zero data retention (ZDR) eligibility applies, with restrictions for Covered Models.